**The life of a turn, described as states**

With Resumable Messages, a beta feature of the Claude API enabled by the `resumption-2026-10-08` header and a `resumption` parameter of type `enabled`, an assistant turn moves through a small set of states.

**Running.** A request is in flight and Claude is producing blocks.

**Paused.** The response has stopped at `max_tokens`, at the server timeout, or with `pause_turn`. After any of these, the API can pause the turn and return a resumption token. You recognize this state by `stop_details.resumption`, which has the type `available` and holds the token. The token represents the block that wasn't finished.

**Resuming.** The application repeats the same request with two additions: an assistant message containing the complete blocks, and the token in `resumption`. The complete blocks are the ones in `content`. Anything in `incomplete_content`, such as an `incomplete_text` item, is left out, since the API replays incomplete blocks.

**Paused again.** Resuming does not always lead to the end. A resuming request can pause like any other, and an output that is large compared to `max_tokens` or the server timeout can cycle through these states several times. On every pass, the application adds the blocks that were just completed and swaps in the new token.

**Finished.** The `stop_reason` is `end_turn`, and the turn is over.

**Stopped without a token.** The pause is something the API can do, not a guarantee. Resumable Messages is intended for long responses, and a short one might not receive a token, so client code needs a branch for that outcome.